Lena's team committed a list of pre-approved commands so that Claude Code could run their build without stopping. On a new build machine, her `claude -p` script behaves as though the list didn't exist, and stderr shows `this workspace has not been trusted`.

The cause is workspace trust. `permissions.allow` rules and `additionalDirectories` in a project's `.claude/settings.json` grant capability, so Claude Code doesn't use them before that folder is trusted. In a `claude -p` or SDK session no dialog appears: the entries stay unused and the warning is printed. In an interactive terminal session where you trusted only a parent folder, the trust dialog appears again, and the entries apply once you accept it.

On the build machine, Lena can trust the folder by hand, setting `projects["<path>"].hasTrustDialogAccepted` to `true` in `~/.claude.json`, with `<path>` as the repository root.